**Q: Our team works in mortgage lending. Am I right that Cotality's MCP server for Claude is really only built for real estate agents?**

No, Cotality describes a wider audience than that. According to Cotality's listing in the Claude marketplace, its MCP server gives access to property data and analytics across real estate, mortgage, insurance, lending and appraisal, and the listing adds that many more workflows are covered as well. Mortgage and lending are both named directly, so your team's work falls within what Cotality says the server supports. Cotality also states that "Available intelligence continues to expand," meaning the company presents the current data and analytics as a set that is still growing.